**Claude Duet ordered something for me with Shop Pay and it showed up damaged. Do I ask Anthropic for the refund?**

Contact the store you bought from. For a purchase that Claude Duet paid for with Shop Pay, Shopify's wallet, the store handles refunds, returns, and problems with the order, so reach out to it directly about the damaged item.

Other issues go elsewhere. A question about your Shop Pay account or about a charge goes to Shop support, and a problem with Claude Duet itself can be reported by telling Claude Duet what happened in the chat. Shop Pay is available only in Claude Duet, a research preview for Pro and Max plans in the US.